**Removing Auto mode for a provider that doesn't review actions**

Suppose users need a model on Amazon Bedrock Mantle whose actions the provider still doesn't review when Claude Code's built-in safety check ends on February 16, 2027. The administrator's step is to take Auto mode out of both the Claude tab and the Code tab of Claude Desktop. The removal reaches each user after that user quits and reopens the app, and the setting to turn off is **Allow Auto mode** (`autoModeEnabled`).